**Building a multi-turn chatbot on Claude in PHP. When I resend earlier thinking, can I shorten or re-encode the signature value to keep my payloads tidy?**

No, leave it untouched. In the Anthropic PHP SDK, a `ThinkingBlock` (the content block that holds Claude's extended thinking) exposes `$block->signature`, and that value is an opaque string. Opaque means it isn't meant for your code to interpret or rewrite. If you pass thinking blocks back in a later turn, each signature must be preserved verbatim.

```php
use Anthropic\Messages\ThinkingBlock;

foreach ($message->content as $block) {
    if ($block instanceof ThinkingBlock) {
        $signature = $block->signature; // keep exactly as received
    }
}
```

Truncating, trimming or re-encoding would all alter the string, so exclude this field from any cleanup step between turns.